Luis builds an agent that checks shipping rates with a carrier's API key. The carrier has reissued the key, and while he is editing the saved entry, Luis would also like to give the variable a tidier name.

The Claude API's beta Update a Credential endpoint (`POST /v1/vaults/{vault_id}/credentials/{credential_id}`) covers the first wish only. For an environment variable credential stored in a vault, `auth.type` is `"environment_variable"`, and three settings can change. `secret_value` replaces the stored secret and takes 1 to 4096 characters with no control characters. `injection_location` controls whether the secret is substituted in request bodies or header values. `networking` sets a new networking scope, replacing the stored one whole.

```json
{"auth": {"type": "environment_variable", "secret_value": "reissued-carrier-key"}}
```

The rename isn't possible through an update, since `secret_name` is immutable. Luis can change the human-readable `display_name`, which is a separate field.